# Design note: thinking configuration for a service that calls Claude Mythos Preview

## Requirements

A report-drafting service on the Claude API wants quick, inexpensive responses for short jobs, an explicit thinking budget for long jobs, and no thinking text in what it displays.

## Constraints

Thinking is always on for Claude Mythos Preview. A request with `thinking: {"type": "disabled"}` returns a 400 `invalid_request_error`:

```text
"thinking.type.disabled" is not supported for this model. Thinking defaults to adaptive mode when not specified; use "thinking.type.enabled" with "budget_tokens" for extended thinking.
```

The message reflects a trait that no other always-on model shares: Claude Mythos Preview accepts extended thinking, written `thinking: {"type": "enabled", "budget_tokens": N}`.

## Decisions

1. **Short jobs omit `thinking`.** The model then runs in adaptive mode. This is the standard fix for the `disabled` error on every always-on model.
2. **Effort controls cost and latency.** Short jobs send the following, which minimizes thinking:

   ```json
   {"output_config": {"effort": "low"}}
   ```
3. **Long jobs may use `enabled` with `budget_tokens`.** The service gates this path on the model being Claude Mythos Preview.
4. **No setting is added to hide thinking.** Always-on models leave the thinking text out by default.

## Portability risk

Decision 3 does not carry over to Claude 4.7 and later models. They lack extended thinking and answer `enabled` with a 400 error beginning `"thinking.type.enabled" is not supported for this model.` Should the service route long jobs to one of them, the request uses `thinking: {"type": "adaptive"}` and steers thinking through `output_config.effort`.